**Q: I administer Claude Code for our engineering team. How do I block people from bypassing permission prompts entirely?**

Set `permissions.disableBypassPermissionsMode` to `"disable"` in managed settings. That prevents engineers from using the `--dangerously-skip-permissions` flag at all.

Managed settings carry organization policy. On Linux, including inside a dev container, Claude Code reads them from `/etc/claude-code/managed-settings.json` and applies them at the highest precedence in the settings hierarchy. You can copy that file into the container from your Dockerfile, but anyone with write access to the repository can change or remove that step. To keep the policy out of the repository, deliver it through server-managed settings from the claude.ai admin console instead.